**Incident review: a Kubernetes service kept sending its old Claude API key**

**Background.** A team moved a service in its Kubernetes cluster to Workload Identity Federation (WIF). WIF lets workloads in a cluster, on a server, or in CI reach the Claude API with short-lived tokens. It depends on an identity provider, a service that issues the workload a signed token (often called an OIDC token) describing what it is. Kubernetes is one such provider, along with GitHub Actions, AWS, and Google Cloud.

**What happened.** The federation setup was finished, and the service's Claude SDK client was created with no credential in code. The service went on authenticating with its API key anyway.

**Cause.** The deployment still defined the environment variable `ANTHROPIC_API_KEY`. Whenever that variable has been set, the SDK and the `ant` CLI take it as the credential and never search for WIF or for a CLI sign-in. This is the documented order and not a fault in the federation setup.

**What was ruled out.** A credential passed to the SDK in code ranks ahead of `ANTHROPIC_API_KEY`. The team searched the code for one and found none, which left the variable as the explanation.

**Fix.** The variable has to be unset in every place the code runs, so the team removed it from each environment's deployment, not only from production. In a shell, the two steps look like this:

```bash
unset ANTHROPIC_API_KEY
ant auth status
```

The second command reports which credential the CLI uses now.

**Follow-up.** The team's migration procedure gained two closing steps: remove `ANTHROPIC_API_KEY` everywhere, then check the result with `ant auth status`.